connect, a component of the Wingspan plugin for Claude, checks the Wingspan connection and reports who it is signed in as. Its description names the moments to run it: after installing the plugin, after re-authorizing, or whenever a user wants to confirm that Claude is reading the right Wingspan account.